Two safe choices exist for a recurring agent job that can tolerate neither a skipped run nor a doubled one: use UTC, or avoid the hours from 1 to 3 AM local. In Claude Managed Agents (beta header `managed-agents-2026-04-01`), a scheduled deployment drops a firing whose local time vanishes when clocks spring forward (2 AM, for instance) and fires twice for a local time repeated when clocks fall back. Both effects come from literal wall-clock matching, the same rule that keeps `"0 20 * * *"` in `America/New_York` at 8:00 PM whether EST or EDT applies.